# Worked example: from one recap to a weekly routine in Claude Cowork

Dana runs paid media for a campaign called Spring Launch. She first follows Claude Academy's "Recap your ad performance" workflow, a marketing task of about 10 minutes in Claude Cowork. It gives her a performance summary, a recommendation on what to improve, a recap deck, a Slack digest, and a refreshable shared artifact.

The recap is due the same morning every week, so she makes it repeatable.

**Project.** Dana creates a Cowork project from her working folder, `Campaigns / Spring-Launch / performance`, so that her data sources, instructions, and scheduled runs stay attached.

**Skill.** The Marketing plugin's `/performance-report` skill is a starting point. She could tailor it or save her finished work as a new skill, and this prompt covers either:

```
Make what we've done in this task so far into a skill, or edit the /performance-report skill with my feedback.
```

After a few minutes of conversation, the skill runs with her standards.

**Schedule.** She could open **Scheduled** in the Cowork sidebar, but she types the command in the prompt instead:

```
/schedule Every Monday at 8am, run /performance-report against the connected ad platforms for this campaign, refresh the artifact, write the recap deck to the performance folder, and post the top-three digest to #paid-media.
```

Each Monday the customized skill pulls fresh data, refreshes the artifact, rebuilds the deck, and posts the digest automatically.

**Sharing.** Her version of `/performance-report` now carries her KPI definitions, deck template, and artifact layout. Dana shares it with the other campaign owners so that all of them report the same way, and leadership reads one consistent recap whichever program it came from.